**When we drain a host, can our Claude Code self-hosted runner tell the server that's why it exited?**

Yes. Claude Code 2.1.271 added a flag for this:

```bash
claude self-hosted-runner --drain-marker-file <path>
```

You give it the path of a marker file. If that file exists at the time of a SIGTERM drain, the runner reports its exit to the server as a host drain. The file has to be present when the drain happens for the exit to be reported that way. The feature is telemetry only, so what it affects is how the exit is reported to the server.